In the internal wiki of a bike-share operator, a single line describes how Anthropic handles the company's data. An engineer copied it from the company's Claude Console organization. Since then, the repair-log classifier and the rider-support bot have moved to Claude in Microsoft Foundry, each in its own Azure subscription, and he wonders whether one line is still accurate.

It isn't, because the unit on Foundry is the Azure subscription. Anthropic configures what it retains from Foundry calls for each subscription. Legacy zero data retention (Legacy ZDR) is enabled per subscription, and so is the HIPAA configuration, which belongs to the HIPAA readiness arrangement for protected health information. The retention settings of a Claude Console organization, including any kind of ZDR, don't apply to Foundry calls.

The wiki needs a separate entry for each subscription. To fill them in, he can ask the Anthropic account team or the Microsoft seller.